**Smart reports and Inference hooks: is any of it inspected?**

Part of it. What a user types or uploads while creating a report is governed by Inference hooks, the Claude Enterprise feature that has your AI security server return allow or deny verdicts on governed requests.

The building of the report is different. Anthropic makes its own model calls to produce your organization's smart reports, and those calls aren't governed requests, so they aren't sent to your endpoint. Your organization sees what the calls produced but not their transcripts.